**Resources compared with tools in MCP**

Resources and tools are two different things that a Model Context Protocol (MCP) server can offer, and they have separate jobs. Resources expose data, while tools perform actions. A resource is therefore the right choice when a client wants to fetch information and nothing has to be carried out. Returning the list of available documents, or returning the contents of one document, are both jobs for a resource.